**Thin answers from a code review bot**

Comments from a pull request review bot feel shallow: it spots typos and misses logic errors. The bot runs on `claude-fable-5-2` with thinking, the Claude API feature in which Claude works through a problem before answering. A teammate suggests pasting "go through this one step at a time" at the top of the prompt.

That instruction isn't the place to begin, because thinking already does the stepwise work. The order to follow is:

1. Start with a prompt that has no step-by-step instruction.
2. If answers are shallow, raise effort, the setting for how many tokens Claude spends on the whole response, including how often and how deeply it thinks.
3. After that, steer the thinking from the prompt.

The bot has already shown shallow results, so raising effort is the next move, and prompt steering follows it.